A satellite-imagery startup wants a failure rate for each tool Claude Code calls. The first attempt searches assistant messages for errors, finds zero, and crashes when it reads `input.file_path` as if `input` were an object.

In a Compliance API local session transcript (Claude Enterprise only), the call and its outcome sit in separate messages. The assistant message holds a `tool_use` block with `id`, `name`, `input`, and `truncated`, where `input` is a JSON-encoded string to parse. The result comes in a user-role message as a `tool_result` block:

```json
{
  "type": "tool_result",
  "tool_use_id": "toolu_01AbCdEfGhIjKlMnOpQrSt",
  "name": "Read",
  "is_error": false,
  "content": [{ "type": "text", "text": "def test_login_expiry():\n    ..." }],
  "truncated": false
}
```

Pair each result with its call by matching `tool_use_id` to the call's `id`, then count `is_error` by `name`.